Olga runs developer tooling for a logistics company and is deciding which integrations deserve further upkeep. Her Claude Code telemetry dashboard showed tool decision events, but she wanted each event to say which shell command, MCP tool or skill was involved.

Claude Code 2.1.157, released May 29, 2026, added that detail. From that version, `tool_decision` telemetry events included `tool_parameters`, which carried bash commands and MCP and skill names. The addition was conditional on an environment variable:

```bash
export OTEL_LOG_TOOL_DETAILS=1
```

With `OTEL_LOG_TOOL_DETAILS=1` set for the engineers' Claude Code sessions, Olga could read `tool_parameters` on each `tool_decision` event and count how often particular commands, MCP names and skill names appeared. An event lacking the field was a reason to check both the variable and the version shown by `claude --version`.